For HIPAA, the dpa-review skill in the privacy-legal plugin of Anthropic's claude-for-legal repository addresses protected health information (PHI) held by a covered entity or business associate. It says the Data Processing Agreement (DPA) needs a Business Associate Agreement (BAA) layered with or integrated into it per 45 C.F.R. § 164.504(e), a permitted-uses clause, and subcontractor BAA flow-down. Breach notification timing should align with HITECH: 60 days to the covered entity, 60 days for the covered entity to HHS, and a 500+ threshold for media. In the skill's words, "A commercial DPA without BAA flow-down for PHI is a defect."